**Q: With the `auto` permission policy in Claude Managed Agents, does `ask` mean the server thinks the tool call is dangerous?**

It doesn't. In the beta Managed Agents API, `auto` means the server judges each invocation individually, and the judgement sits in an `evaluated_permission` object nested inside the event's `evaluation` field. Type `ask` means the server reached no judgement and is holding the invocation for client approval. Its `reason_code` is currently "indeterminate":

```json
{
  "evaluation": {
    "type": "auto",
    "evaluated_permission": {
      "type": "ask",
      "reason_code": "indeterminate"
    }
  }
}
```

Type `allow` means the server judged the invocation safe to execute without client approval. An invocation judged high-risk gets type `deny`. The reason codes come from an open registry, so your client must tolerate values other than "indeterminate".